A live sports-recap service pays extra for quicker output from Claude Opus 4.8 so that summaries appear moments after the final whistle. Its requests name `claude-opus-4-8` and set `speed: "fast"`. The developer is planning the season's maintenance and wants to know whether that setup will keep running into December 2026.

It will not. The setting turns on fast mode, which Anthropic deprecated for Claude Opus 4.8 on October 30, 2026, with removal on November 30, 2026. After the removal date, any request to `claude-opus-4-8` that includes `speed: "fast"` returns an error.

The stated path for continuing with fast mode is migration to Claude Opus 5.5. The recap service should move its fast requests to that model before November 30, 2026, and search its configuration for other jobs that pair `claude-opus-4-8` with the fast setting.